**Q: If I ask for help making a new skill, what kinds of questions should I expect, and will I get buried in them?**

The skill-creator skill in Anthropic's financial-services repository directs Claude, in Step 1 of its process, to ask about functionality, usage examples and triggers. For an image-editor skill, its sample questions include "What functionality should the image-editor skill support? Editing, rotating, anything else?", "Can you give some examples of how this skill would be used?" and "What would a user say that should trigger this skill?" To avoid overwhelming users, the guide advises against asking too many questions in a single message. It says to start with the most important ones and follow up as needed.